Some rules can't be allowed to lapse, yet Claude may obey a Claude Code skill in its first response and stop following it later. For a rule with no exceptions, use a mechanism that fires on an event (before a file edit, for example) regardless of whether Claude is still following the skill's instructions. In Claude Code that mechanism is a hook. It can be defined in two places: a settings file, or the `hooks/hooks.json` file of a plugin.